**Q:** Odd one: `user_profile_already_linked` says the organization already has an active connection, but I checked the User profiles page and none of this customer's profiles shows as Linked. Bug?

**A:** Probably not. In Claude Platform linked billing (beta), each Claude organization can have only one connection (the record tying it to one of your user profiles) to your app at a time. If none of this customer's profiles is linked, the person might have selected an organization that belongs to another of your customers and is already connected through that customer's profile.

Send the person to approve again, and ask them to check which organization they select on the approval page.